**Where `forward_user_identity` may be set**

`forward_user_identity`, the Claude apps gateway upstream option in `gateway.yaml` that passes developer identity downstream, belongs only on an upstream whose `base_url` is a proxy you operate. With the option on, the gateway sends developer emails to whichever server `base_url` names. On a `provider: anthropic` upstream the default `base_url` is the Anthropic API (`https://api.anthropic.com`), and the gateway refuses to start when the option is set on an upstream that points there. The option requires Claude Code v2.1.233 or later on the gateway.